**Q: Where does a skill folder go in Claude Code?**

It goes in one of two directories, depending on the skill's scope. An Agent Skill is a folder of instructions, scripts and resources organized around a SKILL.md file, and installing one in Claude Code means placing that folder in the right location:

```
~/.claude/skills/    (personal)
.claude/skills/      (project)
```

Use `~/.claude/skills/` for a personal skill and `.claude/skills/` for a project skill. The two paths differ only in the leading `~/`, so check which one you typed. Folder placement is the Claude Code method; claude.ai takes a zip upload, and the Claude API uses the Skills API.